Two developers share a PHP prototype that drafts property listings with Claude Managed Agents (beta). Each keeps pasting a personal secret into the bootstrap file and has to remember to remove it before committing.

The Anthropic PHP SDK can find credentials itself. Constructing the client with no arguments resolves them from the environment:

```php
use Anthropic\Client;

$client = new Client();
```

It uses the `ANTHROPIC_API_KEY` environment variable, or `ANTHROPIC_AUTH_TOKEN`, or a profile created by running `ant auth login` with the `ant` command-line tool. This default is the preferred choice for local development, ahead of hardcoding a key.

One developer might export `ANTHROPIC_API_KEY` in her shell while the other signs in with `ant auth login`. The bootstrap file is identical for both, and it holds no secret that needs to be stripped out.